Per-organization RPM, short for requests per minute, is the unit of the Claude Managed Agents (beta) rate limits. Three figures apply:

| Endpoint group | RPM |
|---|---|
| Create operations on Agents, Sessions, Vaults | 300 |
| All other operations on Agents, Sessions, Vaults | 600 |
| All operations on Environments | 60 |

Creating an agent, session or vault therefore has half the allowance of retrieving, listing or archiving one, and Environments make no distinction between creates and other calls.